**Q: We export last month's Claude Enterprise token usage on the 1st for an internal summary. Are the numbers final by then?**

They may still move. Values returned by `GET /v1/organizations/analytics/usage_report` can be revised as late events arrive and reconciliation runs. The revision window lasts until about 7 days after the end of the calendar month in which the usage falls. For example, values for October 1 can change until about November 7. An export taken on the 1st sits inside that window for the whole previous month, so pull the report again after about the 7th if you want settled figures. The endpoint is one of the legacy Claude Enterprise usage and cost reports and needs an API key with the `read:analytics` scope.